A translation agency's director asks for net income and payroll cost from Zoho Books, expecting the usual profit and loss statement.

The report-builder skill in Anthropic's Small Business plugin notes that Zoho Books offers document-level reads only, with no P&L, cash-flow or aging report endpoints. Metrics are assembled from lists of documents, and the report says so. The "net income" she receives is invoiced revenue minus recorded expenses, and it is labelled as such. A true P&L comes from the Reports export. Payroll expense is not available from Zoho Books at all, because there is no P&L to read it from. The skill directs Claude to take payroll from the payroll connector (`month-end-prep` Step 5a) or from an export.